A Claude artifact is a piece of work that Claude builds and keeps open in a panel beside the conversation. It can be a document, a slide deck, a design, a spreadsheet, a whiteboard, a dashboard or an animation. Every artifact also gets its own page and link, which lets a team share it and collaborate on it directly in Claude. Asking for an artifact works on every plan, including Free, but which kinds are available depends on the plan: Claude Docs, Slides and Design are on all plans, while other kinds need a paid plan.